**Defining what a delegated review covers**

Five numbered items set the scope when one example Claude Code plugin command delegates a review to its code-reviewer agent:

```markdown
1. **Static analysis** - Check for code smells and anti-patterns
2. **Security audit** - Identify potential vulnerabilities
3. **Performance review** - Find optimization opportunities
4. **Best practices** - Ensure code follows standards
5. **Documentation check** - Verify adequate documentation
```

The same prompt points the agent to bundled files: lint rules at `${CLAUDE_PLUGIN_ROOT}/config/lint-rules.json`, a security checklist at `${CLAUDE_PLUGIN_ROOT}/checklists/security.md` and performance guidelines at `${CLAUDE_PLUGIN_ROOT}/docs/performance.md`. In the plugin-dev command-development skill of Anthropic's claude-plugins-official repository, this is the "Agent Integration" example.